**Troubleshooting Claude Desktop managed configuration: settings that seem to have no effect**

*A gateway address from the bootstrap server is not applied.* A bootstrap server delivers configuration to Claude Desktop remotely. Release v1.28929.0 (2026-08-11) placed a bootstrap-delivered `inferenceGatewayBaseUrl` behind the `trustBootstrapDelivery` consent prompt, so the address takes effect only after the user allows it. The question is asked once per user and returns if the address changes. Have the user allow the address, or avoid the prompt by supplying the bootstrap URL through device management or by setting `trustBootstrapDelivery` to `true`.

*Requests go to the default Bedrock or Vertex endpoint.* Check who entered the bootstrap server URL. In v1.30096.1 (2026-08-13), the consent prompt was extended to `inferenceBedrockBaseUrl` and `inferenceVertexBaseUrl` for users who typed that URL themselves, in Settings or a local config file. Until such a user allows the delivered endpoint, the app uses the provider's default, and a changed endpoint prompts again. Deployments with a device-managed bootstrap URL or `trustBootstrapDelivery: true` were not affected.

*The history import banner never appears.* Two subfields added in v1.28929.0 both default to off. `claudeAiImport.enabled` defaults to `false`, and the banner and the import actions stay off until it is `true`. `claudeAiImport.bannerBehavior` decides when the banner appears, and takes `off` (the default), `detect`, or `show`:

```json
{
  "claudeAiImport": {
    "enabled": true,
    "bannerBehavior": "show"
  }
}
```

*Conditional Access blocks a managed connector's sign-in.* When the policy requires a managed device, use `managedMcpServers[].oauth.authFlow`, added in v1.25927.0 (2026-08-04). On Windows and macOS it lets the connector sign in through the operating system's Microsoft Entra account broker. Devices that have no broker continue with browser sign-in.